# Design Note: A Litigation-Prep Tool on the Claude API

**Purpose.** This note relates recent work-product decisions to retention choices on the Claude API. The legal points are Anthropic's reading as of June 2026 and are not legal advice.

**Legal context.** Work product is material prepared by a lawyer in anticipation of litigation. *Assini v. Hayward* (N.Y. Sup. Ct.), *Tate Group Automotive v. Legacy Automotive Capital* (Tex. Bus. Ct.), *Morgan v. V2X* (D. Colo.) and *Warner v. Gilbarco* (E.D. Mich.) all treated AI-assisted litigation preparation as protected work product. Each also held that disclosing inputs to an AI tool is not, on its own, a waiver.

**The line the decisions draw.** The protective-order language approved in *Morgan* lets parties upload confidential information to an AI tool when a contract bars the provider from training on, retaining or disclosing it beyond what is necessary to render the service. *Warner* emphasized the recipient: an adversary can cause waiver, whereas a third party with a confidentiality duty typically does not. Anthropic states that it built its commercial terms around this line.

**Retention choices.**

- The standard arrangement for API customers is 30-day retention.
- Zero Data Retention is the alternative, and it is limited to eligible endpoints and models. The design should confirm eligibility for each endpoint and model it uses.
- With Anthropic's most capable models, prompts and outputs are retained for 30 days where safety monitoring requires it. They sit in a governed store with automatic deletion, and the serving path itself is stateless.

**Training.** API content is by default not used for model training under Anthropic's commercial terms.

**Open risk.** No appellate court issued any of these four decisions, the law is moving quickly, and other jurisdictions may rule differently. Anthropic encourages taking deployment decisions to one's own counsel.